A freelance web developer looks after a dozen domains held at Muumuu Domain, the registration service that GMO Pepabo operates. He is tired of opening the management screen for every small change and asks whether the work can move into his AI assistant.

GMO Pepabo's MuuMuu Domain plugin in the Claude marketplace is built for this. It connects through a remote MCP server, and GMO Pepabo says this connection lets users securely integrate the service with external AI applications. According to the company, operations previously done in the management screen can then be completed inside an AI workflow: listing owned domains and their expiration dates, viewing details, checking and changing nameservers, switching auto-renewal on or off, and creating, updating or deleting DNS records. He starts from the plugin's "Add to Claude" button.